Testing the MCP connector (beta) in the Claude Messages API against an OAuth-protected Model Context Protocol (MCP) server calls for an `access_token` value to paste into the server's `authorization_token` field. A guided tool can produce one. In its left sidebar, set **Transport type** to **SSE** or **Streamable HTTP**, then enter the server URL. Choose **Open Auth Settings**, then **Quick OAuth Flow**, and authorize. Keep pressing **Continue** under **OAuth Flow Progress** until reaching **Authentication complete**. The tool is the MCP inspector, launched on a machine with Node.js installed:

```bash
npx @modelcontextprotocol/inspector
```